**Claude for Manufacturing: scope and design**

Claude for Manufacturing is an Anthropic plugin kept in the `claude-plugins-official` GitHub repository. Its skills cover the everyday work of a plant: quoting make-to-order jobs, writing nonconformances and 8Ds (structured problem-solving reports), diagnosing breakdowns and reporting the morning numbers. All of this rests on one dataset, joined from the systems and exports that the plant already has.

Version 1.0.3 contains 17 skills, of which 12 are atomic skills and 5 are chains. It also has 11 contracts. These cover the handoffs between skills, along with the records that the dashboards and the plant setup keep.

Nobody has to memorize commands. A user describes the need in ordinary words, and the matching skill picks up the request. The plugin's README pairs this with a rule about changes: every skill that would change something pauses first, and "nothing is applied, sent, or written to your systems without your say-so."

The plugin also assumes little about integration. A connector is a link between Claude and one of the plant's systems, and eleven of the twelve atomic skills work without any. A folder of CSV files from scheduled exports is enough to run them, and the README calls such exports "the designed path, not a fallback". Connectors make the data fresher but are not mandatory for those eleven skills. The twelfth, `design-space-explore`, is the exception because it needs a live connection to a computer-aided design (CAD) system.